**Q: I'm new to the Zoom Video SDK on Flutter. What are the basic steps to get a user into a session?**

The Zoom plugin for Claude, found in the anthropics/knowledge-work-plugins repository under `partner-built/zoom-plugin`, includes a Video SDK Flutter example called "Session Join Pattern". It lays out four steps. First, your backend signs the Video SDK session token. Second, the app creates a `JoinSessionConfig`, the object that holds the session name, token, user name and media options. Third, the app calls `joinSession` with that config. Fourth, the UI reacts to session and user event callbacks. The first step belongs to the server, and the remaining three take place in the Flutter app.